Adding `statuses[]=pending` to the Admin API's `GET /v1/organizations/invites` narrows a Claude Enterprise organization's invite list to the outstanding ones. The parameter is passed once per state, so a second state means a second `statuses[]`. Without it, the endpoint returns `pending`, `accepted` and `expired` invites together, most recent first. The call works with an Enterprise Admin API key that has `read:members` or the read-only `read:org_audit` scope.

```
GET /v1/organizations/invites?statuses[]=pending
```